An analytics tool turns plain questions into SQL with Claude. Its prompt was refined while the effort setting was high, a later probe suggested that a lower setting is cheaper, and the developer plans to combine the two results in a config file and deploy.

The combination has not yet been confirmed. The winning prompt was selected at the earlier effort point, and the direct interaction between prompt and effort is unmeasured, so a prompt tuned under rich thinking may not hold at lower effort. The last step of an eval-driven cost-reduction search insures against this. The developer re-samples effort around the chosen point at n>=3 and treats that run as the confirm of model, prompt and effort together. The quality, cost and mechanism gates are registered before it fires, and held-out cases are used if any exist.